**Q: We'd love a spot where staff can ask Claude questions about our own company. Is there something prebuilt, or do I write it from scratch?**

There is a prebuilt option in Claude Desktop on third-party platforms (3P). Open the in-app configuration window, go to **Managed projects**, and use the **Add** menu, which offers **Ask your org**. In that project, Claude answers questions about your organization from the connectors that the user has on, so its sources depend on each person's active connectors.

**Ask your org** is a managed project, meaning a ready-made project that an administrator adds to every user's projects, with each user getting a copy. Managed projects need Claude Desktop 20.10192.0 or later. Update devices first, since earlier versions don't recognize the `managedProjects` key.